**A mistyped UUID and a disabled endpoint look identical**

Mistype an organization ID so that it is no longer a valid UUID, request an organization your key does not cover, or call while the endpoint is not enabled for your parent organization: the Claude Compliance API answers each with the same 404 `not_found_error`, "not found in this organization's hierarchy". The sameness keeps an organization's existence from being disclosed. List organizations settles whether the ID is good, and if it is, the endpoint is not enabled and your Anthropic representative is the contact. The endpoint behaving this way is `GET /v1/compliance/organizations/{organization_id}/settings`.